**Architecture decision record: message threads for interactive traffic only**

**Status.** Accepted.

**Background.** Our service calls Claude in two ways: live agent sessions through the Messages API and nightly jobs through Message Batches. Message threads, in beta behind the `message-threads-2026-08-12` header, keep a conversation on the server so that later turns send only new messages, which lowers time to first token in long agent loops.

**Decision.** Live sessions use threads. Nightly jobs don't, because Message Batches doesn't support them: an item that includes `thread` ends with an `invalid_request_error` in the batch results.

**Constraints that we accept.**

- The agent's `clear_tool_uses_20250919` edit comes out, since it returns a 400 on a thread. The only context edit that a thread accepts is `clear_thinking_20251015` with `keep: "all"`, and any other or missing `keep` fails.
- Threshold compaction uses `compact_20260112` with `pause_after_compaction` set to `true` (it defaults to `false`) and without `instructions`. We run on the Claude API, where that form is available. It is also available on Claude Platform on AWS and Claude in Microsoft Foundry. Every other form returns a 400.
- Threads are not eligible for zero data retention (ZDR), although the API keeps them only in memory, encrypts them under a server-managed key, and never writes them to durable storage. Other ZDR eligible features are unaffected by our use of threads.

**What would reverse this decision.** Two organization settings rule threads out. HIPAA readiness is reported as `hipaa` in `error.details.unsupported`, and Inference hooks are reported as `inference_hooks`. If either is ever enabled for our organization, live sessions return to sending the full conversation without `thread`.